`domino-debug`, `domino-deploy`, and `domino-setup` are the three specialized agents in the Domino Data Lab plugin for Claude. `domino-debug` debugs Domino issues, including app deployment problems, job failures, environment build errors, and connectivity issues. `domino-deploy` deploys applications, models, and endpoints, which includes deploying React/Streamlit/Dash apps, publishing model APIs, and configuring deployments. `domino-setup` sets up new Domino projects, environments, and configurations, including experiment tracking and GenAI tracing. Each agent's description on the marketplace listing says to "Use PROACTIVELY" for its tasks.